Four limitations define event delta previews in Claude Managed Agents (beta), the feature that streams an agent's response text while the model is still generating it. First, previews are best effort, and the server might shed deltas under load. Second, nothing is replayed when a client reconnects. Third, coverage stops at assistant text on the one thread that the connection is reading. Fourth, the `event_start` and `event_delta` events are never persisted. The buffered `agent.message` event, emitted after the model request completes, remains the authoritative record.